**Intake form: bucket details requested from the AWS team**

We are preparing customer-owned storage for Enterprise Frontier Safeguards (EFS, in beta), which keeps a workspace's Sealed Safety Data in an Amazon S3 bucket in our own account. Your answers go into `provider_config`, the object that identifies the bucket when we register it with the Claude Admin API. Registration tells Anthropic which bucket we intend to use, and we may do it before the bucket exists, so planned values are acceptable. The Claude Console uses them to fill in the setup file, so please be exact.

**1. Owning account (`account_id`).** Give the ID of the AWS account that owns the bucket. It has 12 digits, and we send it as a string.

**2. Bucket name (`bucket_name`).** Propose a globally unique name of 3 to 63 characters. Use only lowercase letters, digits and hyphens, with no dots, and make both the first and last character a letter or digit. If the setup file is going to create the bucket, don't give us the name of a bucket that we already own.

**3. Region (`region`).** Name the AWS region where the bucket will be, chosen from the regions that Anthropic supports. If the bucket ends up in a different region from the registered one, activating it fails.

We fill in `type` ourselves, and for S3 its value is `aws`. A completed form becomes an object like this one:

```json
{
  "type": "aws",
  "account_id": "111122223333",
  "bucket_name": "acme-claude-retention",
  "region": "us-east-1"
}
```